During co-browsing, a customer needs to see the PIN to give the support agent and needs to know when that agent has connected. The co-browsing guide in the Zoom plugin for Claude (anthropics/knowledge-work-plugins) covers both with listeners registered through `session.on` on the Zoom Cobrowse SDK session. One listener writes the PIN into the page:

```javascript
document.getElementById("pin-code").innerText = payload.pincode;
```

The other shows the message "Agent is now viewing your screen". The PIN arrives with the `pincode_updated` event, and the notification is triggered by `agent_joined`.